**Q: `quickdesign spy add` gave me a 400 on a Facebook URL. I assume trying the fb.com and mobile versions of the link is the way forward?**

The QuickDesign skill advises against it. If `quickdesign spy add <slug-url>` returns a 400 with this message, the Playwright probe that converts the page's slug into a numeric ID has given up:

```
Could not resolve "..." to a numeric Facebook page ID
```

The skill tells Claude not to keep retrying URL variants, because the brand's Facebook handle is unusual. It cites Bombas as a case where resolution failed even though `facebook.com/bombas` is the actual URL. Claude is told to ask the user for the numeric Facebook page ID instead, since `quickdesign spy add <numeric-id>` skips Playwright and goes straight to the Meta API.